A freelance bookkeeper on a Mac asks Claude to download a client's utility invoices, and the job halts at the login screen. His passwords live in 1Password, and he has been signing in by hand before every task.

1Password for Claude, which is in beta on macOS, fits this case. When a task in Claude in Chrome, the browser extension, requires signing in, Claude can request the login from 1Password instead of stopping at the login page. The bookkeeper approves each request with biometrics. 1Password then fills the credential directly, so Claude never sees his password or one-time code. Approval happens per request, so he should expect a biometric prompt every time Claude asks for a login.